**Q: We pointed a Claude API beta request at a bucket in Google Cloud and it came back saying the project isn't verified. What hasn't been verified?**

Ownership of the project has not been verified. The error code `gcp_project_not_verified` means your organization has not proved that it owns the Google Cloud project that holds the key or bucket. The same code applies whether the resource is a key or a bucket, and the error message names the field, which shows you the part of the request at fault.

In the Claude API beta reference this code carries HTTP status 400. Its details object is `BetaGCPProjectNotVerifiedErrorDetails`, with `error_code` set to `"gcp_project_not_verified"`.